**`hello-mcp`, the sample service for MCP tunnel testing**

`hello-mcp` runs the Python sample MCP server, `hello_server.py`, inside the Docker Compose stack for MCP tunnels on Claude Platform (research preview). It uses `python:3.13-slim`, mounts the script read-only, installs the `mcp` package and starts the server. The proxy route `echo: http://hello-mcp:9000` points at it. Append it to the compose file in either install flow:

```bash
cat >> docker-compose.yaml <<'EOF'

  hello-mcp:
    image: python:3.13-slim
    working_dir: /app
    volumes:
      - ./hello_server.py:/app/hello_server.py:ro
    command: sh -c "pip install --quiet mcp && python hello_server.py"
    restart: unless-stopped
EOF
```